Nothing warns your client when a session on a self-hosted Claude Managed Agents server starts without its repository. The session runs anyway, with the code missing. To rule this out in a sandbox image of your own, make sure that the repositories are cloned before the worker launches. Copy `image-build/with-repositories.sh` from the release archive to `/usr/local/bin/cma-with-repositories`, make the copy executable, and start the worker through `cma-with-repositories`.